"Which of these do I keep?" asks the maintainer of a spreadsheet-cleanup agent running on the Claude API. One change shortened the wait, one caps runaway tasks, and one is faster but costs more per task.

A measured latency search, which weighs many speed changes on an eval, marks a change "kept" when it did its job on this workload. For an ordinary change, the job is a shorter wait on the chosen metric. A change that is a limit, like the cap, is judged differently: quality must have held, and the record shows how many tasks the limit ended and the new worst case. Every kept change also gets a note on whether it costs quality or money, and one that does is called a trade. The faster but costlier change is a trade, so it is added to the other kept changes separately when combinations are tested.